**Claude switching on or off in Slack after adopting Terraform**

Claude can turn on or off in Slack at the moment a Claude Enterprise organization brings an existing channel or a workspace under Terraform. Stored values missing from `settings` are erased permanently, apart from a channel's reply mode. Importing, or writing out each value to keep, prevents the loss. The step that triggers it is the first `terraform apply` of the beta `anthropic_beta_claude_tag_slack_channel` or `anthropic_beta_claude_tag_slack_workspace` resource.